An online furniture shop writes product blurbs with Claude Haiku 4.5. To skip chatty introductions, the developer starts the reply himself: he adds "This piece" as the model's own opening words and lets it finish the sentence. He is preparing the move to Claude Haiku 5.5.

His technique is called assistant prefill, which means ending the `messages` array of a Messages API request with an assistant turn for the model to continue. Prefill must be replaced when migrating to Claude Haiku 5.5, and the request should end with a user turn. He removes the trailing assistant message and states the wish in the user message:

```json
{
  "model": "claude-haiku-5-5",
  "max_tokens": 16000,
  "messages": [
    {
      "role": "user",
      "content": "Write a blurb for an oak desk. Begin with the words 'This piece'."
    }
  ]
}
```